**Standard installer, Claude Desktop on third-party (3P), everything switched off. What still goes out to Anthropic?**

Only `downloads.claude.ai`, which the app uses at session start for the VM workspace bundle and the Claude CLI binary. The one other required egress is your inference provider.

That answer depends on two conditions. First, all six Anthropic connections must be off: crash, error, and performance reporting; product analytics; non-essential services such as icons, artifact previews, and MCP App widgets; auto-updates; the model catalog; and the Web Fetch domain check. Second, the device must not use the Enterprise Admin Console or optional features such as SSH remote sessions. With Microsoft Foundry, the Claude API, Claude Platform on AWS, or Claude Models on Google Cloud (Anthropic managed), conversation content also reaches Anthropic-operated infrastructure.